A Claude Code or Cowork screen that keeps updating on a phone after mobile access was blocked is a known limitation. Most such screens stop within an hour, though a Claude Code session open on some older app versions isn't time-limited. Likewise, a voice call in progress runs until it ends (about an hour at most), an open tab may show its content for a while, and older Claude for iOS versions may still open on-screen files and images. All of these can outlast a Mobile app restriction on Team and Enterprise plans.